**I'm new to porting Python to TypeScript. How did a port in the code-migration-kit's toml run end up emitting "01xundefined", and what rule was suggested?**

Python sequence indexing raises IndexError out of bounds, while JavaScript returns `undefined`. In the run1-toml difference report of Anthropic's code-migration-kit-with-claude-code repository, Python's `_dump_str('\x01')` in toml 0.10.2 raised IndexError. Translation A, the rulebook-driven port, silently concatenated `undefined` and shipped `"01xundefined"` under the rules then in force, with zero flags. Amendment 2 proposed an addition to rulebook section S2: any translated index or `.at()` access whose Python counterpart can raise must either replicate the throw with an explicit bounds check or carry a marker.